"All models" is the model range given for every API that has OpenTelemetry support on Claude Platform. It applies to the Messages API on all seven supported platforms. It applies equally to Managed Agents on the Claude API, Claude Platform on AWS and Claude Models on Google Cloud (Anthropic managed), the three platforms that list it. No platform narrows OpenTelemetry, the vendor-neutral tracing standard, to a subset of Claude models.